Before Claude can join any of a team's channels, one thing has to be in place at the workspace level: the installation of Claude Tag. A knowledge worker who hopes to write to Claude in a channel or thread, as they would to a teammate, therefore depends on Claude Tag already being installed in the workspace that holds those channels.